Halfway through a long refactor, a mobile developer realizes that Claude needs a permission rule changed and access to a sibling folder holding shared code. She would rather not wait for the turn to end.

Claude Code 2.1.234 made both possible mid-work. `/permissions` can be opened while Claude is working, and rule changes apply to the rest of the current turn. To add the folder, she can type the command with its path at any point during the work:

```
/add-dir <path>
```

In the fullscreen TUI, Claude Code's fullscreen terminal interface, six dialogs also open mid-turn as of this release: `/add-dir`, `/autocompact`, `/theme`, `/help`, `/config` and `/advisor`.